**I pasted a sample call from the Claude Opus 5.6 migration guide. Is `max_tokens=4096` the recommended value?**

```python
response = client.messages.create(
    model="claude-opus-5-6",
    max_tokens=4096,
    messages=[{"role": "user", "content": "..."}],
    output_config={"effort": "medium"},
)
```

Don't treat it as a recommendation. `max_tokens` is the request's output limit, and those migration examples set low output limits, 4096 being one of them. Revisit the number whenever you copy an example into a project. Keep in mind that thinking is always on for Claude Opus 5.6, so the limit should leave room for it.

The rest of this Python call can stay as it is: the model ID is correct for the Claude API, and `medium` is the default effort level.